**My understanding is that Translate Listings for Etsy only writes new translations, so it's no use for the French version of a listing I already have. Correct?**

No, the plugin also checks translations that already exist. Translate Listings for Etsy, a plugin in the Claude marketplace, includes a skill called `review-translation` for this purpose. It examines an existing translation of an Etsy listing for four kinds of problem: lost facts, tags over 20 characters, wrong words and unnatural phrases. The skill is meant for cases such as a seller pasting in a translation or asking whether it is good, so your French text fits.